**Q: I'm new to the Claude for Office admin tooling and found a folder called python-bootstrap in Anthropic's financial-services repo. What does it do?**

That folder, `claude-for-msft-365-install/examples/python-bootstrap` in the anthropics/financial-services GitHub repository, is a minimal FastAPI implementation of the Claude in Office `/bootstrap` endpoint. A bootstrap endpoint is a service you host and point the Claude Office add-in at when you want per-user MCP servers, skills or dynamic config. The reference server validates the caller's Entra ID token, then returns that employee's `skills` and `mcp_servers`. It decides what to return using a simple RBAC (role-based access control) table in which the first matching rule applies.